**Recipe: give up on one job and keep the conversation going**

**Situation.** An agent uses async tools on the Claude Messages API. A remote job was answered with a `tool_result` of `status: "running"`. Claude then called `wait`, the wait tool, and that response is stored in `messages` with the call unanswered. The remote system has now lost the job, so its real outcome can't be sent.

**Why act.** As long as the call's latest result reads `running`, Claude might wait for something that never arrives, including on any later send of the conversation. A call is left open only when its real outcome can still be delivered.

**The message.** End the call and answer the pending `tool_use` block together:

```json
{
  "role": "user",
  "content": [
    {"type": "tool_result", "tool_use_id": "toolu_22", "content": "A result arrived."},
    {
      "type": "tool_result",
      "tool_use_id": "toolu_21",
      "content": "Job 40. This tool call was stopped before it finished. Its outcome is unknown.",
      "status": "failed"
    }
  ]
}
```

`A result arrived.` is the recommended answer to a wait call. Any other unanswered `tool_use` block in that last response needs its result in this message too.

**Sending.** The conversation continues, so the message goes in the next request. An application that has stopped work on the conversation skips the request and only stores the message, which takes effect on the next send.

**Variations.**

- Here Claude's response follows the running result, so the `failed` result is added. With no response after the call's last result, replace that result. If it was a progress update, move its output into the `failed` result or it's lost.
- If the last response has a server tool call or MCP connector call with no result, the rules for server tools apply.